**Declaring a slow tool without a special flag**

Planning a night of snowmaking for a ski resort takes the simulation several minutes, and the developer of the resort's Python assistant is hunting for a setting that marks the tool as long-running. Async tools on Claude Platform's Messages API have no such setting. The slow tool keeps the usual `name`, `description` and `input_schema`, and the description can mention the duration in plain words. A call becomes async when the application answers it with a `tool_result` whose `status` is `"running"`.

The one addition to `tools` is the wait tool:

```python
tools = [
    {
        "name": "plan_snowmaking",
        "description": "Plan snowmaking for one slope. A run takes minutes.",
        "input_schema": {"type": "object", "properties": {"slope": {"type": "string"}}, "required": ["slope"]},
    },
    {"type": "wait_20261101", "name": "wait", "max_wait_seconds": 600},
]
```

The API passes the 600-second limit on to Claude but measures no timeout, so the resort's code has to apply it. Async tools need no beta header of their own.